A game studio generates character dialogue with Claude and is moving the project to a cloud provider. Its setup checklist says to cap monthly cost on the default workspace and to throttle the prototype team's workspace. The build engineer can't find a way to finish those steps on the new platform.

Workspace limits let an organization set spend and rate limits below its own, but availability depends on the platform:

- On Claude Models on Google Cloud (Anthropic managed), spend limits are not available for the default workspace.
- On Claude Platform on AWS, spend limits are likewise not available for the default workspace, and per-workspace rate limit configuration is not available either.

The cost cap on the default workspace therefore comes off the checklist for both platforms. If the studio picks Claude Platform on AWS, the step that throttles the prototype workspace comes off too.